**MCP `headersHelper` and plugin `userConfig` values in Claude Code**

`headersHelper` is an MCP server config field whose value Claude Code passes to a shell. In a plugin, Claude Code can't hand it `userConfig` values, the settings the user was prompted for. The field rejects `${user_config.*}`, and the helper's environment carries `CLAUDE_PLUGIN_ROOT`, `CLAUDE_CODE_MCP_SERVER_NAME`, and `CLAUDE_CODE_MCP_SERVER_URL` but no option values. A helper script that needs an option has to obtain the value on its own.